**Q: My new workspace is ready but the bucket isn't. Can I send a few test requests while I wait to turn on EFS? We've never had Legacy ZDR.**

Wait. Send nothing to that workspace until Enterprise Frontier Safeguards (EFS, in beta) has been turned on for it.

Your order is otherwise correct for an organization without a Legacy Zero Data Retention (ZDR) arrangement. On Claude Platform on AWS, the workspace comes first, created on the Workspaces page with the **Enterprise Frontier Safeguards** card left unselected. The card depends on your bucket, and in this flow the bucket is added only after the workspace exists. So add the bucket, turn on EFS, and start sending requests after that.